**After a customer call, am I right that Salesforce in Claude drafts the CRM updates for me to check, rather than leaving it all to me?**

Yes. Following each call, Salesforce in Claude works from either the call transcript or the seller's own notes. From that input Claude produces three things: a follow-up email, a summary for the deal channel in Slack, and draft updates to the opportunity in Salesforce, such as next steps, stage, and close date. The opportunity updates are drafts for the seller to review. By default, Claude asks the seller to approve each proposed change before it is written to Salesforce, which remains the system of record.